**I know my prompt goes to the session as some kind of "event," but what does that object look like in the Python SDK for Claude Managed Agents?**

It is a dictionary whose `type` is `user.message` and whose `content` is a list holding a text block. You place it in the `events` list of `client.beta.sessions.events.send()`, with the session ID as the first argument. Claude Managed Agents is in beta, and the call lives under `client.beta`.

```python
with client.beta.sessions.events.stream(session.id) as stream:
    client.beta.sessions.events.send(
        session.id,
        events=[{"type": "user.message", "content": [{"type": "text", "text": task}]}],
    )
```

Note the nesting in this pattern: the send happens inside the `with` block, so the event stream is already open when the task goes out. `task` is your prompt string, and `session` is the session you created earlier.